**What does contacting RAINN over Signal look like in practice, for the survivor and for the person replying?**

A survivor finds RAINN (the Rape, Abuse & Incest National Network) on Signal the same way they would find anyone else on the app, and simply sends a message. On the other end, the message arrives in the same console that RAINN's support specialists already use. Specialists aren't logged into Signal and don't switch between tools. RAINN CTO William Bondurant, describing the integration to Anthropic, said it is end-to-end encrypted, with no survivor PII (personally identifiable information) retained in RAINN's system and no break in anonymity.